# Vulcan Technologies: a timeline of its start

Vulcan Technologies, a Y Combinator startup in the S25 batch, works on the complexity of regulatory code. This sequence follows Anthropic's article of November 17, 2025, "How three YC startups built their companies with Claude Code." Claude Code is Anthropic's agentic coding tool.

**April 2025: founding.** Tanner Jones, the CEO, and Aleksander Mekhanik co-founded the company. Neither had a traditional engineering background. Mekhanik had studied ML and mathematics in college. Jones had last programmed in a high school AP JavaScript class, where students wrote code with pen and paper.

**By May 1, 2025: first prototype.** The two founders built a prototype of their first product for the office of Virginia's governor and won the contract over established consulting firms. "The entire prototype was made using Claude," Jones said. "This was pre-Claude Code. It was literally copy-pasting scripts into the web app, swapping out methods."

**After the prototype: a technical hire.** Christopher Minge joined as CTO. He had worked at Google on Gemini and Waymo. The article reports that the trio's velocity multiplied again when Claude Code launched.

**After Vulcan's Virginia work: an executive order.** The article says that Virginia's governor liked Vulcan's work so much that he signed Executive Order 51, which mandates that all state agencies use "agentic AI regulatory review."

**Four months, in Jones's summary.** Jones said that in four months the company secured state and federal government contracts and raised an $11m seed round "from some of the top VCs." It did so, he said, with three founders, "only one of whom was properly technical." His view was that none of this would have been possible without Anthropic's tools.